Coming up with new ideas to test remains the team's job, while backtests, signal code and data exploration are handed to Claude. That is how Anthropic divides routine work from work needing human judgment for one front-office function of a financial firm. The function is quantitative research, one of the ten seats covered in Anthropic's guide "The AI investment firm".